In the legal-response skill of Anthropic's Legal Productivity Plugin, a privacy inquiry template has four key elements. It refers to the organization's privacy notice, gives specific answers based on current practices, links to relevant privacy documentation, and provides contact information for the privacy team. The skill, invoked as `/legal-response`, assists with legal workflows but does not provide legal advice, and it says qualified legal professionals should review generated responses before they are sent.